**Q: Command reaches my LAN host from the terminal. Same command in a Claude Code background session: `connect: no route to host`. macOS 15. Why?**

On macOS 15 and later, a background session that lacks Local Network permission can fail with `connect: no route to host`, even though the identical command succeeds in your terminal. Background sessions are the Claude Code conversations that run without a terminal attached and that you manage in agent view, which is in research preview.

If macOS displays a prompt asking for permission to find devices on local networks, click **Allow**. Then have that same session run the command again.